Moving a per-request value such as today's order details from the top of a prompt to the bottom, below the fixed instructions, alters the text that the model receives. Results can't be assumed to stay the same, so the new arrangement needs a check on an eval (the application's quality test set). The reason to make the move is prompt caching on the Claude API, which favors a layout with static content first and whatever varies placed afterward.